**Q: How would I spot thinking-block stripping in my usage metrics? We run agent loops on several Claude models.**

Chart `cache_creation_input_tokens`, the count of tokens written to the prompt cache, for each turn. With thinking enabled, stripping appears as a spike on turns where a plain user message comes after tool use. On that request the Claude API removes previously cached thinking blocks, and every message after the first removed block falls out of the cache.

Split the chart by model. This pattern belongs to Opus models before 4.5, Sonnet models before 4.6 and Haiku models through Haiku 4.5, which don't preserve previous-turn thinking. On Claude Opus 4.5 and later, Sonnet 4.6 and later, and Haiku 5.5, those blocks are preserved by default and that same request leaves the messages cache valid.